**Are "student agency" and "equity of access" the same idea in AI Fluency for K-12 Educators? And why is the environment on the list?**

They are separate concerns in this Claude Academy course. Student agency is about control: does the student, the educator or the system decide how AI is used? Equity of access is about distribution: who benefits from AI, and who might be excluded because of access or resources? Environmental impact appears as a further ethical tension, asking how the energy use, compute demand or scale of AI systems figures in your ethical decisions. These three sit alongside dependency, de-socialization and bias among the six tensions in the course's ethics lesson.